An amateur observatory lends out telescope nights through a Python assistant. After Claude requests a booking, the developer's code invents a fresh reference number and attaches it to the outcome it reports back, assuming any label will do.

The Claude API already supplies the label. When Claude calls a tool, the response includes a `tool_use` content block with three parts: the tool's `name`, a unique `id`, and the structured `input` holding the arguments. The app runs the tool, then answers with a `tool_result` block whose `tool_use_id` is copied from that `id`. The two values must match, so a home-made number is wrong there.

```python
tool_use = next(block for block in response.content if block.type == "tool_use")
print(tool_use.name, tool_use.input)

result_block = {
    "type": "tool_result",
    "tool_use_id": tool_use.id,
    "content": json.dumps(result),
}
```

Here `result` is whatever the observatory's booking function returned.